**Our support team lives in Intercom, but I work in product. My understanding is that the Intercom connector for Claude is pitched at people outside support too. Is that correct?**

That matches what the listing says. The Intercom page in the Claude marketplace states that the Intercom MCP Server, which gives AI tools access to Intercom conversations, tickets and user data, lets "teams across your business, not just support" use that data in their workflows. Shaping the product roadmap is one of the examples it gives, which fits a product role. The listing's stated aim is that every team can act with clearer visibility into what customers need.